# Cache audit for a Claude app that injects system messages

Run this audit when an application appends `role: "system"` messages to `messages` on a supporting model such as Claude Opus 5.6 and you want to verify that prompt caching still pays off. It covers the Claude Messages API and Amazon Bedrock (`bedrock-runtime`), where the feature works through InvokeModel only, not Converse.

**Does the request contain `cache_control` at all?** Look for the top-level automatic caching field or an explicit breakpoint on a content block. If neither is present, nothing is cached, because a mid-conversation system message does not create an entry by being appended.

**Is the breakpoint on a block that never changes?** Suitable places are the end of the top-level `system` field, the end of the tool definitions, and a stable point in the message history.

**Does the new system message come after it?** Placed there, it leaves the prefix hash as it was and the cache still hits.

**Are one-turn reminders enabled properly?** A turn-scoped message sets `clear_at: "next_user_message"` and stops rendering once a later user message exists. This beta needs `mid-conversation-system-clear-at-2026-08-21` in the `anthropic-beta` header, or in the body's `anthropic_beta` array for InvokeModel calls on `bedrock-runtime`. Without it the request fails with an error such as `messages.3.clear_at: Extra inputs are not permitted`.

**What should be reprocessed when a reminder clears?** Take the sequence user turn, reminder, assistant turn, new user message. On the request that adds the new user message, a breakpoint on the first user turn still matches, as does any breakpoint before it. With the breakpoint on that turn, the reprocessed history is the one assistant turn between the cleared reminder and the new message.